**Why a new grant can be listed for removal**

A network grant added yesterday can turn up on the removal list in the openshell-policy reference (anthropics/claude-quickstarts), and so can a grant that promote gave a different name because its original name was taken. In each case the count of uses comes out empty, since uses are tallied by rule name over the window and the age of the grant is not considered. A person should read the proposed diff of `policy.yaml` before accepting it. The step with this limitation is shrink, the counterpart to promote that takes unused access away.